**I keep seeing Project Glasswing mentioned alongside Claude Mythos Preview. What did Anthropic actually announce?**

Anthropic announced Project Glasswing as its urgent attempt to put the strong cybersecurity capabilities of Claude Mythos Preview to use for defensive purposes. At the time of the announcement, Claude Mythos Preview was Anthropic's newest frontier model. A technical blog post accompanied the announcement, and together they described how AI models are rapidly cutting the resources, time and skill required to find and exploit vulnerabilities in software. Later the same week, Anthropic published "Preparing your security program for AI-accelerated offense," a set of security recommendations for defenders.